While reviewing a junior colleague's pull request, Amara notices that every Zoom credential has been added to the Unity client's settings so the video feature "just works". She suspects that one of them should not be there and wants something to cite.

The Zoom Plugin, a partner-built Claude plugin in the anthropics/knowledge-work-plugins repository, covers it in the Video SDK Unity reference. There, `ZOOM_VIDEO_SDK_SECRET` is described as the token signing secret, and its requirement reads "Yes (server only)". The value is needed, but only on the server. That matches the reference's note that `VIDEO_SDK_TOKEN` should be generated by the backend.

Amara asks her colleague to remove the secret from the Unity client and set it on the server instead. The value is found in Zoom Marketplace -> Video SDK app -> App Credentials. The Unity app gets its token from the URL in `VIDEO_SDK_TOKEN_ENDPOINT`.